Gareth, the Primary Owner of a furniture manufacturer's Claude Enterprise organization, sees that every security check on his settings overview has passed. He is pleased and drafts a line for the company newsletter saying the firm's Claude setup is now "certified." Is that wording accurate?

It is not. The overview is Security Center, found in Organization settings > Security posture on the web, and Anthropic states its limits directly: it is guidance based on Anthropic's configuration best practices. It is "not a certification or a guarantee of compliance with any law or standard."

Passing the controls, then, does not certify the company or prove that it complies with anything. Gareth can accurately write that the team reviewed its Claude Enterprise security settings against Anthropic's configuration guidance, and he should drop the word "certified."